Every morning a support lead scrolls through yesterday's tickets looking for outages and for messages from the largest accounts, then flags them by hand before standup.

The email-agent demo in the anthropics/claude-agent-sdk-demos repository includes an example action for this. Actions are specific operations that run with one click in the chat, defined as TypeScript templates that the chat agent fills in with parameters. The template "Label Urgent Customer Support Emails" has the id `label_urgent_customer_support` and is stored at `agent/custom_scripts/actions/label-urgent-customer-support.ts`. It identifies support emails that contain urgent keywords or come from VIP customers, and labels them. Its one parameter is an optional number:

```typescript
hoursBack: {
  type: "number",
  description: "How many hours back to check (default: 24)",
  default: 24
}
```

The default of 24 covers the lead's daily check. After a weekend, a value such as 72 widens the search.